Two labelled lines tell the reader of a close packet what a month-end close covered. One begins with "Reconciled:" and lists the systems that were used, marking for instance Xero as ledger, Shopify as settlements and Ramp as cards. The other reports whatever was missing, why, and that the close excludes it:

```
Not available: Stripe — auth expired Jul 24. Stripe activity is not included
in this close.
```

This two-part layout comes from the example sources note in month-end-prep, a skill of the Small Business plugin by Anthropic.